**Q: Am I right that Anthropic's research-synthesis skill trusts what users actually do over what they say they want when judging how solid a finding is?**

A: Yes, that is one of its two comparisons. When the `synthesize-research` skill in Anthropic's product-management plugin scores an opportunity, one dimension is evidence strength, which asks how confident the team is in the finding. For that rating, behavioral data ranks above stated preferences. The other comparison concerns the number of sources: multiple sources rank above a single source. The skill writes both compactly as "Multiple sources > single source, behavioral data > stated preferences." A finding backed by observed behavior from several sources therefore rates higher than one resting on stated preferences from a single source.